Uninstalling a plugin in the Claude Code VS Code extension removes it from the scope displayed on its row in the plugins dialog, which `/plugins` opens. One layout uses the row's trash icon for this, and the other uses **More actions > Uninstall**. The trash icon applies when **New Look** is off, and the menu path applies when **New Look** is on.